**I assumed gene activity scores in the scvi-tools skill's PeakVI workflow come from averaging the peaks near each gene, with no extra inputs. Is that how it works?**

No, on both counts. The PeakVI reference in Anthropic's bio-research plugin uses a helper, `compute_gene_activity(adata, peak_gene_map)`, and it needs peak-gene annotations supplied as a dict that maps peaks to genes. For each gene it finds the mapped peaks present in `adata.var_names` and sums their accessibility per cell rather than averaging:

```python
gene_matrix[:, i] = np.array(adata.X[:, peak_idx].sum(axis=1)).flatten()
```

Here `peak_idx` holds the column positions of that gene's peaks. The function returns a new AnnData whose `X` is a sparse `csr_matrix` of cells by genes, with the original `obs` copied over and the genes as the `var` index.